Ravi is building a Zoom check-in kiosk for a coworking space. The kiosk has no browser, and he needs it to find out when a member has finished approving access.

Zoom's Device Flow, meant for devices without browsers such as TVs and kiosks, handles this through polling: the device asks repeatedly whether authorization is done. According to the zoom-oauth skill in the partner-built Zoom plugin (anthropics/knowledge-work-plugins), the kiosk must poll at the interval returned by `/devicecode`, which is usually 5 seconds. Ravi should read that returned value instead of assuming five seconds.

His polling loop also has to handle three responses:

```
authorization_pending
slow_down
expired_token
```

The skill's `examples/device-flow.md` file contains a complete polling implementation, and `troubleshooting/common-errors.md` covers device-specific errors.